Mateo, a logistics coordinator, starts a Cowork task on his laptop to reconcile shipping manifests. The add-on he put into Cowork himself last month doesn't load. He assumed company settings couldn't touch it, since he added it on his own.

His Claude Team or Enterprise organization has most likely turned plugins and skills off for everyone, using the switch under **Policy** in **Organization settings**. With that switch off, Cowork tasks on members' computers start without plugins, and that includes plugins members added to Cowork themselves. The tasks also start without the skills that sync from claude.ai.

An Owner of the organization can turn the switch back on. Mateo should also know that Claude Desktop may have removed synced plugins and skills saved on his computer. Those download again once the switch is on, without any changes he made to them.